Who gets in, and for how long, are both decided on the federation rule when Idira Secure Workload Access (SWA) workloads reach the Claude API through Workload Identity Federation. To restrict who, write out the workload's complete SPIFFE ID, such as `spiffe://prod.example.com/k8s-nodegroup/ns/my-namespace/sa/my-service-account`, and reserve `*` for IDs that have a changing part. That value goes in `subject_prefix`. To restrict duration, give the rule a limit on access token lifetime, for example `600`, in the field `token_lifetime_seconds`. Other factors can limit the lifetime as well.